Moody's Credit MCP is described on the Claude marketplace as providing "a unified layer across core credit data categories commonly used in risk assessment." Through that layer it offers three things: financial analysis, default risk metrics and qualitative insights. The listing's claim is that these categories of credit data are reached through one layer that spans them.